Verisk XactRestore, a plugin in the Claude marketplace, lets Claude take four kinds of action inside XactRestore workflows. Claude can create rooms, add and adjust line items, apply Quick Estimates, and surface pricing details. XactRestore is the Verisk product in which restoration and remodeling professionals build these estimates. According to the plugin's marketplace listing, contractors stay in control of every change.